A string such as `"1.0"` appears at the top level of Anthropic profile files, both in `configs/<profile>.json` and in `credentials/<profile>.json`. It follows a `major.minor` pattern, and the Anthropic SDK fills it in on its own. Someone writing a profile config manually can skip it, because the SDK reads a config without it as being current. The field that holds this string is named `version`.